**I sent `"reply_mode": null` to reset a Claude Tag channel and got refused. Null clears the other settings, so why not this one?**

`reply_mode`, which controls how Claude takes part in a Slack channel, is the exception in the Claude API's beta Claude Tag settings: a stored reply mode can be changed but never cleared. Null sent to a channel that stores one is refused, which is what you ran into. Null sent to a channel that stores none changes nothing. To get Claude's default behavior back, send `automatic` explicitly in `settings`:

```json
{ "reply_mode": { "type": "automatic" } }
```

Claude then reads along, joins in when it can help, and pauses on its own in quiet or busy channels.